**Getting to `secret/tunnel-setup created`**

Seeing `secret/tunnel-setup created` confirms that a Helm install of a Claude Enterprise MCP tunnel now holds its new setup token. Two moves produce that line: clearing any earlier Secret, then building a new one from the token that you paste at the prompt.

```bash
kubectl -n mcp-tunnel delete secret tunnel-setup --ignore-not-found
(
  printf 'Setup token: '; read -rs TOKEN; echo
  [ -n "$TOKEN" ] && printf %s "$TOKEN" |
    kubectl -n mcp-tunnel create secret generic tunnel-setup \
      --from-file=setup-token=/dev/stdin
)
```

Note down a wrongly stored credential before the delete removes it from `tunnel-setup`. Swap `mcp-tunnel` for your install name if it differs. A research preview tunnel qualifies from release 3.0.0.